"Meeting Notes — Skills Over MCP WG" is a category in the GitHub Discussions of the modelcontextprotocol/modelcontextprotocol repository. It is where the Skills Over MCP Working Group (WG) publishes the notes from its meetings. This Model Context Protocol (MCP) group defines how agent skills, which are structured instructions for agent workflows, are discovered, distributed and consumed through MCP.